**Is key creation hiding in the CLI?**

*I couldn't find a `create` on the Python API keys accessor, so I figured `ant` might expose more than the SDK does. Does it mint new Anthropic API keys?*

The CLI matches the SDK here. For the Admin API's API keys resource, `/v1/organizations/api_keys`, only `list` and `update` are listed, and there is no `create` method on either surface:

- Python: `client.beta.organization.api_keys`, with `list` and `update`
- CLI: `ant beta:organization:api-keys list|update`

Design the automation around reading and changing keys that already exist. If you parse the responses, note that on API version `2026-10-21` a key no longer includes `workspace_id`, and no error says so. Read `scope` instead: `scope.workspace_id` holds the key's workspace, and an all-workspaces key has `scope: {"type": "organization"}`.